**Four wrong assumptions about self-hosted Claude Managed Agents settings**

*"The server only works with GitHub, because the error said so."* A self-hosted Claude Managed Agents server answers with a `400` when a repository URL is on a host missing from `git.allowed_hostnames`. The message names `github.com` as the required host whatever the list contains. Other Git hosts work once they are listed and meet the server's Git limits.

*"Setting `git.repository_skills` to `false` shields the agent from repository skills."* The setting (`CMA_GIT__REPOSITORY_SKILLS`, default `true`) decides only whether the server tells the agent to look in `.claude/skills` in its session's repositories. An agent that lists the repository's files can still come across a skill and follow it. Whoever has commit access to that directory can instruct the agent.

*"Registering an OAuth client means storing a client secret."* For workload authorization grants, where the server asks an OAuth authorization server for an agent's access token, each entry of `agent_identity.wag.authorization_servers` can have a `client_id`. You fill it in only if the authorization server needs a registered client. No secret goes with it: the signing key from the agent identity settings authenticates the client.

*"The commit author name can be changed alone."* An agent's commits show `Claude` and `noreply@anthropic.com` by default. The name comes from `git.commit_author_name` (`CMA_GIT__COMMIT_AUTHOR_NAME`) and the address from `git.commit_author_email` (`CMA_GIT__COMMIT_AUTHOR_EMAIL`). Set the pair together, for example `Build Agent` with `build-agent@example.com`.